Roots define a security boundary for a Model Context Protocol (MCP) server by naming the local files and folders it may access. If the Desktop folder is the only root granted, files in other locations, such as Documents or Downloads, are off limits to the server. This boundary carries an important condition: the MCP SDK does not enforce root restrictions automatically. The limit holds only when the server developer writes the check that compares requested paths against the approved roots.